The production recommendation in the Claude Cookbook guide "Classification with Claude" is to use RAG with chain-of-thought: retrieve similar labeled examples into the prompt and have Claude reason step by step before giving a category. This approach gave the best accuracy in the guide's Promptfoo evaluation, 95.59% in a run recorded on `claude-haiku-4-5`. On current Claude models, which do not accept `temperature`, the guide advises leaving sampling at its defaults.